`streaming` is one of the additional model gateway settings on a self-hosted Claude Managed Agents server, beyond the `url`, `format` and `model_map` keys that the sample `gateway` blocks contain. A setting named `inference.headers` exists as well and doesn't appear in those samples either. The server's configuration reference lists the gateway's other settings together with `inference.headers`.